To find out which environment a deletion confirmation refers to, read `environment_id` from the response of the Claude API's Delete Environment endpoint (beta). The identifier shows up twice in that `BetaEnvironmentDeleteResponse` object, and the two copies never differ. The second copy is the field named `id`, which carries a deprecation notice that points to `environment_id` as its replacement.